**The setup wizard and `graph_client_id`**

The setup wizard generates manifests for organizations that deploy Claude for Outlook through a third-party platform, such as an internal LLM gateway, Amazon Bedrock, Google Cloud Vertex AI, or Microsoft Foundry. If such an organization has registered its own Entra application for Microsoft Graph access, it gives that app's client ID to the wizard as `graph_client_id`. This takes the place of opening the manifest file and adding the client ID to its URLs by hand.